**"This account is not approved by your enterprise admin"**

A Claude Desktop user who sees "This account is not approved by your enterprise admin" has signed in to standard Claude Desktop with an account outside the organization that the device allows, and can do nothing except log out. The message comes from the `forceLoginOrgUUID` key in the device's managed profile. Restarting the app after that profile arrives on the device is the last step when an administrator deploys the key.